Nicole Hedley, co-founder of the AI-native software development company Headstart, offered a hypothesis about the engineering profession in Anthropic's case study on her company's use of Claude. "My hypothesis is software engineers will be way more expensive, and the expertise will be more important with what good looks like, and how to plug the pieces together," she said.